Restaurant menus pass through a Go translation service that collects Claude's streamed reply and publishes it. Its author treats the end of the loop as success and throws away one return value with `_`. A colleague worries that a failed run could publish half a menu.

Collecting a stream into one message with the Claude API Go SDK involves two separate error checks. `message.Accumulate(stream.Current())`, which adds the current event to an `anthropic.Message`, returns an error that gets tested on every pass. `stream.Err()` gets tested once, after `for stream.Next()` exits.

```go
stream := client.Messages.NewStreaming(ctx, params) // params: anthropic.MessageNewParams
defer stream.Close()
message := anthropic.Message{}
for stream.Next() {
    if err := message.Accumulate(stream.Current()); err != nil { // check 1
        log.Fatal(err)
    }
}
if err := stream.Err(); err != nil { // check 2
    log.Fatal(err)
}
```

The service should publish `message.Content` only after both checks pass.